Hannah builds software for a catering firm whose agent can place supplier orders through one of the firm's own tools. When a call comes back needing confirmation, a manager will click approve or reject, and Hannah needs to know what her program sends and in which order.

The tool is a Claude Managed Agents custom tool, configured under `tools.custom` in the Anthropic Terraform provider's `anthropic_beta_agent` resource. The server's decision for each call appears in `evaluated_permission` on the `agent.custom_tool_use` event. When the decision is ask, the client first answers with `user.tool_confirmation`, naming the event id. If it allowed the call, the client then runs the tool and sends `user.custom_tool_result` for the same id.

So Hannah keeps the event id, sends the confirmation carrying the manager's answer, and places the order and reports its result only when that answer was to allow.